The lone backend developer of a meeting-notes app would rather not hand-write the logic that works out which business customers qualify for zero data retention (ZDR) on Claude Platform. She already uses Claude Code.

Claude Code can write the code for this eligibility check. First she updates it:

```text
claude update
```

Then, in the repository that builds the app's requests, she runs this prompt:

```text
/claude-api customer-zdr-eligibility
```

Two things stay out of the session: the names of her end customers (the businesses that use the app) and Anthropic's eligibility list. Neither should be pasted into Claude Code. The prompt doesn't work with telemetry off, or when Claude Code runs through a cloud platform or a Claude apps gateway.